**Archiving or deleting a vault or credential**

Archiving or deleting a vault, or a credential stored in one, removes the secret from running Claude Managed Agents (beta) sessions without a restart. Allow for a delay before the removal takes effect. The sessions themselves keep running, so interrupt them too. The removal also does not reach a token that the agent already fetched with the secret; that token stays in the sandbox.